**Claude API key secrets and the Admin API**

The secret value of a Claude API key is never part of the response to `GET /v1/organizations/api_keys/{api_key_id}`. For viewing or creating one's own keys, the place to go is the Claude Console's API keys page. The request serves a different purpose, managing keys programmatically, and it must be made with an Admin API key. Its name in the Claude Admin API is Retrieve API Key.